Instead of every teammate running a private conversation with an AI, a team can bring its people and its agents into a common space where all of them work from the same context. Humans and agents then sit side by side rather than in separate silos. The "Why multiplayer AI matters" lesson on Claude Academy gives this arrangement its name, multiplayer AI, and sets it against the solo approach called single-player AI.